A migration checklist for refusal-retry code should include the beta header. Take an app on Claude Platform on AWS that redeems credit tokens while sending `server-side-fallback-2026-07-01`, and is now being redeployed on Amazon Bedrock. The destination lists just `fallback-credit-2026-07-01` and `fallback-credit-2026-06-01`, so the app should switch to one of them. A move to Amazon Bedrock (bedrock-runtime) or to Claude Models on Google Cloud (Google managed) calls for the same change. These headers enable fallback credit, the Messages API beta that makes retrying a refused request on another Claude model cheaper.